**`/.well-known/oauth-protected-resource/mcp`: the sub-path probe**

`/.well-known/oauth-protected-resource/mcp` is the sub-path metadata address for an MCP server whose endpoint is at `/mcp`. In the Model Context Protocol (MCP) specification 2026-07-28, a client requests it first when a 401 response offered no `resource_metadata` URL and the client falls back to well-known URIs:

```http
GET /.well-known/oauth-protected-resource/mcp
```

If the document exists, the MCP server returns protected resource metadata containing the authorization server URL. This probe is not applicable when the MCP server is at the root.